**Q: Salesforce and Claude for Financial Advisors: what's the claimed benefit?**

A quote in Anthropic's Claude for Financial Advisors announcement said that connecting Salesforce to Claude lets the client relationships firms have built on Salesforce travel with the advisor. It attached a condition: this happens within the permissions and controls that the firms already have in place. The quote opened with the view that advisors do their best work with the full picture of a client in front of them. Anthropic listed Salesforce among the connectors that were already available in Claude, alongside Microsoft 365, DocuSign, Box, S&P Global and Morningstar. A connector is what lets Claude access a provider that an advisor relies on.